# IT Briefing: The Sandstone Connector for Claude

**Subject.** This briefing covers the connector that links Claude to Sandstone, a system for legal departments' work. It summarizes what Sandstone's listing on the Claude marketplace says about the connector's interface, tools and limits.

**Interface.** The connector works through the Sandstone API, which uses GraphQL. Its reach is limited to the signed-in user's workspace and permissions. Technical documentation is available at https://docs.sandstone.com/mcp.

**Tools.** The connector provides three tools to Claude:

- `execute`
- `introspect`
- `search`

**Write access.** Claude can create and update three kinds of records on the user's behalf: requests, tasks and comments. This ability is conditional. It applies only if the user allows it when connecting, so the decision is made by the user at connection time. A user who does not allow it has a connector through which Claude cannot create or update those records.

**Excluded actions.** Three actions are out of Claude's reach through the connector. Claude cannot change who has access to the Sandstone workspace. It cannot touch billing. It cannot delete records in bulk.

**How the limits combine.** The signed-in user's workspace and permissions set the outer boundary of the connector. Within that boundary, the user's choice at connection decides whether Claude may create and update requests, tasks and comments. Workspace access, billing and bulk deletion stay excluded whichever choice the user makes.